On her second week as a junior DevOps engineer, Aiko is asked to change one setting in the Claude Gateway deployment and report the address where the service ended up. She opens the folder and is unsure where each thing lives.

The folder is the Claude Gateway Terraform (Cloud Run) example in the anthropics/claude-code repository, and it has five files with separate jobs:

- `versions.tf` pins the google and random providers.
- `variables.tf` declares all inputs, with defaults that match those of `setup.sh`.
- `main.tf` holds the resources.
- `outputs.tf` exposes the service URL, the OAuth redirect URI, the service account and DB info.
- `terraform.tfvars.example` is copied to `terraform.tfvars` and edited.

So Aiko looks up the input in `variables.tf`, puts her value in `terraform.tfvars`, and finds the service URL among the outputs. The copy is made like this:

```bash
cp terraform.tfvars.example terraform.tfvars   # edit it
```